**Troubleshooting `/eval-builder` in Claude Code**

`/eval-builder` is a public beta command that tests `/code-review` on past pull requests from your repository.

**The command is turned off.**
Check your telemetry settings. `/eval-builder` requires telemetry to be on, and `DISABLE_TELEMETRY`, `CLAUDE_CODE_DISABLE_NONESSENTIAL_TRAFFIC`, and a few other settings disable the command.

**Usage exceeded the cost limit Claude displayed.**
This can happen. Claude shows the number of reviews and the run's cost limit ahead of every run, but your total can be higher than that limit. Both activities draw on your usage: building the test set and running the eval.

**The comments on GitHub don't match the eval.**
Eval scores measure the `/code-review` command. Code Review, the service that comments on GitHub pull requests, performs a review of its own, so its results can differ.

**The summary doesn't name the missed bugs.**
A score combines results from many pull requests. Ask Claude which bugs `/code-review` missed and why.

**You need details from a previous run.**
Results are saved next to your test set, so you can ask Claude about earlier runs as well as the latest one.

**Noise dropped after a `REVIEW.md` edit.**
Noise is the average number of comments on healthy pull requests, meaning those with no known bug. A lower figure can hide a loss, because some of the vanished comments may have been real bugs. Ask Claude which comments disappeared.

**A comment on a healthy pull request found a genuine problem.**
Ask Claude to list the important comments on healthy pull requests so that you can label them as real bugs.